**Must I restructure everything because a fallback credit won't redeem?**

Bit of a panic here. Our Claude Managed Agents code runs in a `limited` cloud sandbox, and a Messages API request got the 400 saying its fallback credit `cannot be redeemed from a sandbox with restricted network access; retry without it`. Is relocating the call my only way forward?

**Answer:** There are two routes in Managed Agents (beta). Moving the call out of the sandbox is one. The other is available once you've received that 400: send the request again, leaving the credit off. If the request came through Claude Code or the Claude Agent SDK, that credit-free retry is done for you. Avoid switching to `unrestricted` networking as a third route, since it lets anything in the sandbox leave.